Analyzing the tags, forms, signatures and attachments in a PDF is one of several features that a single Claude marketplace listing advertises. Alongside what it calls advanced analysis, the listing names password protection, watermarking, page editing, compression, the merging and splitting of files, and conversion of PDFs to multiple formats and back. These features reach Claude Desktop through an MCP (Model Context Protocol) server named the Avanquest PDF API Extension.